**Worked example: turning four old exams into a study plan**

Suppose a student collects four past exams from one professor and runs exam-forecast, a skill in the law-student plugin of Anthropic's claude-for-legal repository that looks for patterns in earlier exams.

The sample is rated first. Under the skill's scale, fewer than 3 exams is thin, 3-5 is moderate, and 6 or more is strong. Four exams earn a moderate rating.

Next comes the historical subject-weighting table. Every topic gets its average weight on past exams, a syllabus entry of yes, partial or no, and a forecast weight of heavier, stable or lighter. The student can read across one row to see how much a topic counted before, whether it is being taught this semester, and where the forecast places it.

The study emphasis recommendation then sorts topics into three tiers, drawing on both past exam patterns and current syllabus coverage. If the student has 50 hours for this final, the skill's percentages work out as follows:

| Tier | Topics | Share | Hours of 50 |
|---|---|---|---|
| Heavy | likely to anchor the exam | 40-50% | 20-25 |
| Moderate | supporting | 30-40% | 15-20 |
| Sanity check | covered but historically under-represented | 10-20% | 5-10 |

The Sanity check hours are there just in case. The skill holds that a forecast adjusts weight and eliminates nothing, so the full syllabus still has to be studied; it warns that skipping a topic for being under-represented in the past is how students get burned.

One gap remains. If the professor has dwelt on a new case in lectures this year, the four old exams will not show it, and the skill will not account for the shift until the student mentions it.